**One alarm for three kinds of data**

An on-call engineer at a ferry-ticketing service has a single runbook entry, "bucket unwritable," and treats everything Anthropic puts there as one pile. Enterprise Frontier Safeguards (EFS, in beta) can place three categories in a bucket you own, and each deserves its own entry because readership and failure behavior differ.

- **Sealed Safety Data** is prompts, responses, and model reasoning, encrypted in Anthropic's format. Your team can't read it. After a write-failure grace period of up to 24 hours, Anthropic might refuse requests.
- **Transcripts** are prompts and responses your team can read. They stop arriving while writes fail.
- **Safety Correspondence** is Safety Cases, Safety Notices, and your Safety Case Responses, readable by your team and Anthropic. Failures play out as for Transcripts.

On Claude Platform and Claude Platform on AWS, losing only the Transcript and correspondence storage doesn't block requests.